**Lecture notes: why the text-printing loop has two type switches**

Students who first stream a reply with the Claude API Go SDK often ask why one switch is not enough to reach the text. The answer lies in how the data is nested. A stream delivers events, and one kind of event, the content block delta event, contains a delta that has a type of its own. Each level is unwrapped with `AsAny()`.

```go
stream := client.Messages.NewStreaming(ctx, params)
defer stream.Close()

for stream.Next() {
    event := stream.Current()
    switch eventVariant := event.AsAny().(type) {
    case anthropic.ContentBlockDeltaEvent:
        switch deltaVariant := eventVariant.Delta.AsAny().(type) {
        case anthropic.TextDelta:
            fmt.Print(deltaVariant.Text)
        }
    }
}
if err := stream.Err(); err != nil {
    log.Fatal(err)
}
```

The outer switch asks what kind of event `stream.Current()` returned and lets only `anthropic.ContentBlockDeltaEvent` through. The inner switch inspects `eventVariant.Delta` and acts only on `anthropic.TextDelta`, sending `deltaVariant.Text` to `fmt.Print`. Neither switch has a `default` branch, so an event or a delta of any other type matches no case and the loop moves on without output.

Two statements frame the loop. Directly below the line that creates the stream stands `defer stream.Close()`. After the closing brace of the loop, the program reads `stream.Err()` and stops with `log.Fatal(err)` if the value is not nil. This frame is not special to printing: the pattern that accumulates events into a final message opens with the same deferred close and finishes with the same `stream.Err()` check, and only the work inside the loop differs.